**People keep mentioning "skills" for Claude. What is one, in plain terms?**

A skill is a set of written instructions. Claude opens those instructions when the job in front of it matches the skill. In Claude Academy's AI Fluency for Scientists (beta) course, for instance, you end up with a tested skill that does part of your work the way you would do it yourself. Because a skill is made of written instructions, improving one means changing what they say: you can ask Claude to revise the instructions and show them to you, and then read them over.